A security reviewer named Tomás is auditing how Claude sessions reach his company's cloud accounts. The operations team tells him that risky calls are already switched off, so the list of permitted destinations needs no review.

The team runs Claude Code's self-hosted Agent Proxy and has set `SELF_HOSTED_AGENT_PROXY_BLOCK_DANGEROUS_CLOUD_CALLS`, an environment variable that adds best-effort blocks on sessions' cloud calls. That setting doesn't replace the host review. Calls through an `aws_credentials` or `gcp_access_token` entry run as the proxy's cloud identity, and whether or not the variable is set, five kinds of host must stay out of the entry's `allowed_hosts`:

- Secret and key stores, such as AWS KMS
- Identity services, such as STS and IAM
- AWS CloudFormation
- Services that run commands as the caller, such as `cloudcli.googleapis.com`
- Shared hosts, such as `www.googleapis.com`

Tomás checks each such entry against all five kinds.